A seed-catalog company's event handler crashes on a missing key whenever its Claude agent, running on Amazon Bedrock, asks to reserve stock. The code looks for the permission verdict on each request, and the field simply isn't there.

The agent uses Claude Managed Agents custom tools, which are functions that the company's application runs. On Amazon Bedrock, and likewise on a self-hosted Claude Managed Agents server, `agent.custom_tool_use` events have no `evaluated_permission` when none of the agent's custom tools sets `permission_policy`. Setting the field on at least one custom tool of the agent fixes it. The accepted values are `always_allow`, `always_ask` and `auto`:

```json
{
  "type": "custom",
  "name": "reserve_stock",
  "description": "Reserves seed packets, lowering available stock.",
  "input_schema": {
    "type": "object",
    "properties": { "sku": { "type": "string" } },
    "required": ["sku"]
  },
  "permission_policy": { "type": "auto" }
}
```

The handler can then check the verdict before running a call.